An eager analyst proposes gathering every company that could conceivably acquire a client's cold-storage business, hoping that a very long list will impress the owner.

The buyer-list skill in the Investment Banking plugin of Anthropic's anthropics/financial-services repository takes the opposite view. It puts quality over quantity and states that "a focused list of 30-40 well-researched buyers beats a list of 200 names". Two further instructions shape that shorter list. The skill tells Claude to always ask the seller whether there are buyers they want included or excluded, so the owner's wishes about particular names are checked. It also says to update the list as the process progresses, moving buyers between tiers, the ranked groups that set the order of outreach, based on feedback.